**Q: Fairly green with Helm. I thought digests were only for container images. Does the chart for the Claude Enterprise MCP tunnel have one as well?**

It does. Anthropic published a digest, a `sha256:` value, for the Helm chart along with the ones for the images. The chart is named `tunnel`, and version `3.0.0` was released for Claude Enterprise MCP tunnels on December 15, 2026 with this digest:

```text
sha256:0a37c8cdadc366611c92db24d0c13bb616484d036acf7454b1d275fe9d92aa17
```

That value applied to the chart only. The two images in release 3.0.0, `tunnel-gateway` `v1.0.0` and `tunnel-client` `v0.4.9`, each had a different digest. Once the chart is installed with `helm`, the command `helm list -n mcp-tunnel` shows the chart version, which is the number that the release is listed under.